Fetching a guest's booking history before the first Claude API call should save a round of the loop, reasons the developer of a hotel concierge bot. His spreadsheet agrees, and he is ready to ship.

The spreadsheet rests on this approximation:

```
task time = calls × time to first token + output tokens ÷ output speed + everything else
```

That equation is only first-order. It sets the order in which to try changes, not the verdict on any of them. Some effects show up only in measurement: a prefetch like his can delay the first token, and a smaller model can finish later.

He should time the current setup beside the prefetch version within one run, on the same tasks and from the same client, because latency varies with traffic load and time of day. If the difference falls inside the noise, the result is "can't tell."